**First week on the team. One of our MCP servers shows a pause icon and "Pending approval". Who approves it?**

You do. The full Claude Code status reads ``⏸ Pending approval (run `claude` here and approve when asked)``, and it appears on a project-scoped MCP (Model Context Protocol) server, meaning one defined in the project's `.mcp.json`, that you haven't approved so far. Open a terminal in the project folder, start Claude Code, and approve the server at the prompt:

```bash
claude
```

This status reflects a configuration decision and isn't a connection failure. A cloned repository also can't approve its own servers: approval settings committed in `.claude/settings.json` are ignored until you trust the folder.